If a JSON parser fails on tool arguments taken from a Claude Compliance API local session transcript, check whether the block's `truncated` flag is true. Arguments are delivered as a JSON-encoded string, and a shortened string ends partway through the document, so it does not parse. Requesting the session again with the query parameter below asks for the server maximum of approximately 1 MiB.

```
?tool_use_input_max_bytes=-1
```

The string in question is the `input` field, which sits beside `id` and `name` in a block of type `tool_use`.